`TODO(port):`, `PERF(port):` and `BUG(port): <repro>` are the three greppable markers of the run1-toml Translation Rulebook (Python toml 0.10.2 to TypeScript) in anthropics/code-migration-kit-with-claude-code. The first flags a deferred decision and the second flags code known to be slow; both must follow the exact format. Amendment A2 added the third, for defects in the Python code that the port reproduces. Every translated file must also end with a status line:

```ts
// PORT STATUS: confidence=<high|medium|low> todos=<N>
```